An application that wants a Claude Managed Agents (beta) session's running totals doesn't need to fetch the session over and over. The cumulative figures arrive as an event, readable either from the session stream or from the session's event history. That event is `session.usage`. Inside its snapshot is the session's `usage` object (`Usage` in C# and Go), accompanied by the session's `budget` (`Budget` in C# and Go) only in sessions where a budget has been set.